A DevOps engineer copied Anthropic's example container setup for Claude Code into his repository. Now he has two changes to make, adding a compiler and setting an environment variable for every session, and he isn't sure which file handles which.

The Claude Code reference dev container, from the `anthropics/claude-code` repository, splits the work between two files. `devcontainer.json` defines the volume mounts, the `runArgs` capabilities, the VS Code extensions, and `containerEnv`. The `Dockerfile` defines the base image, the development tools, and the Claude Code install.

His compiler is a development tool, so it goes in the `Dockerfile`. The environment variable belongs in `containerEnv` in `devcontainer.json`, which applies variables to every Claude Code session in the container. This one prevents Claude Code from auto-updating after install:

```json
"containerEnv": {
  "DISABLE_AUTOUPDATER": "1"
}
```